Anthropic's example Python async tool loop for the Claude Messages API handles an ended turn according to whether a tool call is still running, that is, answered so far only with `status: "running"`. If one is, the loop waits up to 30 minutes for a running call to finish and then sends the late results. If none finishes in that time, the loop ends. When Claude ends its turn with no call running, the loop ends as well.